**`--add-dir` and `/add-dir` trust prompt in Claude Code 2.1.326**

`--add-dir` is a command-line flag and `/add-dir` a slash command for adding a folder in Claude Code, Anthropic's agentic coding tool. Version 2.1.326 changed both so that, in local terminal sessions, they show the trust prompt for a folder the user has not trusted yet. The following command refuses such a folder:

```bash
claude --bg
```